**We don't run Kubernetes. Can we still use MCP tunnels on Claude Platform, and do we lose the automatic credential setup?**

You can, and you lose nothing there. The tunnel stack, which runs inside your network, has two deployment options: Docker Compose on a single host, or Helm on a Kubernetes cluster. Each supports both credential flows. In the programmatic-access flow, the stack fetches the tunnel token and registers a CA certificate automatically. In the manual flow, you supply the token and register the certificate yourself.

One of the two deployments is necessary. A tunnel created in the Claude Console carries no traffic until the stack is running and has dialed in with the tunnel token. MCP tunnels are in research preview.